**How do I change models in the VS Code chat panel, and why did my `max` effort choice not stick?**

To switch models in the Claude Code VS Code extension, click the current model's name at the bottom of the prompt box, or type `/model` in the prompt box. Either one opens the model picker.

When the model supports it, the picker also has an **Effort** control for selecting an effort level. What you saw with `max` is the intended behavior: the `max` level lasts only for the current session. Every other level works differently, because selecting it makes it your default for that model. If you want `max` in another session, select it again there.